**The order of checks for a Zoom Contact Center web integration**

A preflight pass on a Zoom Contact Center web integration begins with the integration surface and the required credentials. It moves on to lifecycle order, then event and state handling, then cleanup and upgrade posture. Quick probes come next, followed by a fast decision tree that maps failures to causes, and the pass ends with source checkpoints, which list official and raw docs. This eight-part sequence is that of the Zoom plugin's Contact Center Web 5-Minute Preflight Runbook in Anthropic's knowledge-work-plugins repository.